The client said yes on Tuesday, and Tomasz, a freelance management consultant, now has agreed scope, dates and fees sitting in a proposal. He has to get those terms into an agreement, and in six months he expects to need a renewal as well.

The `contracts-and-client-documents` component of Automations.app's Proposal & eSign Proposals plugin, listed in the Claude marketplace, is meant for this step. According to Automations.app's listing, it turns confirmed proposal terms into drafts for contracts, client documents, renewals, handoffs or changes. Two words in that description matter to Tomasz. The input is "confirmed" terms, so the component fits the moment after he and the client have settled them. The output is "drafts", so what he receives is a draft of the contract. The same component covers his later renewal or a change to the work.